Every evening, an online furniture store has Claude write descriptions for the day's newly listed products. A script sends the requests one by one, and nobody reads the results until the merchandising team arrives the next afternoon. The store is paying for fast answers that it never uses.

Batch processing on Claude Platform fits this job. It gives 50% off for work that can wait up to 24 hours. Output quality is not lowered by the discount, which is why batch processing counts among the free wins alongside prompt caching and token hygiene.

What the store gives up is latency. Before moving the job, the developer should confirm that the descriptions can arrive as much as 24 hours later without blocking anyone. The same store's live shopping assistant, where a customer waits for each reply, cannot accept that delay and is the wrong workload for batch processing.